**Are the proof endpoints mandatory for checking the Access Transparency log? I've used tile-based logs before.**

They are only a convenience. The transparency log (beta) follows the C2SP tlog-tiles format, and hash tiles are its primary interface, so a client can compute inclusion and consistency proofs locally from them. Two conditions apply. The tlog-tiles client must support ECDSA note keys. A generic client also needs a thin wrapper, because the log is read through the Compliance API: it has to send the `x-api-key` and `anthropic-version` headers. When the key belongs to a parent organization, the wrapper adds the `organization_id` parameter as well.